Reaching every group under a Claude Enterprise parent organization takes an Admin API key that works across all organizations. A single-organization key is limited to the groups available to its own organization, though it may still carry the group scopes. Groups are shared by the parent and all organizations beneath it, and their job is to connect members with custom roles. That model is role-based access control, the origin of `rbac` in `/v1/organizations/rbac_groups`, `read:rbac_groups` and `write:rbac_groups`.